To judge more accurately whether to join a Slack conversation without being asked, Claude now reads all of the messages in a channel and so understands its full context. That channel-wide view is combined with Claude's memory and with the standing instructions its users have set. Anthropic announced this change to Claude Tag, its product for putting Claude in Slack channels, on August 13, 2026, in an article titled "Claude Tag now reads even more of the room."